`@anthropic-ai/bedrock-sdk`, the TypeScript and JavaScript library that accesses the Claude API via AWS Bedrock, supports seven runtimes:

- Node.js 18 LTS or later, limited to non-EOL versions (those that have not reached end of life)
- Deno v1.28.0 or higher
- Bun 1.0 or later
- Cloudflare Workers
- Vercel Edge Runtime
- Nitro v2.6 or greater
- Jest 28 or greater with the `"node"` environment

Jest's `"jsdom"` environment and React Native are not supported at this time.